**Can my `confirm` callback detect "this click is a Buy button" and prompt only then?**

Not from what it's given. In the beta computer toolset of Anthropic's Python and TypeScript SDKs, `confirm`, the approval callable you pass to your desktop driver, receives the tool and that tool's input. It doesn't receive the screen. Completing a purchase or sending a message arrives as a plain `left_click`, `type`, or `key` call, like any other. Decide which tools require approval by looking at the applications Claude can reach on that desktop. For instance, if a reachable application lets a click send a message, include the click tools among those a person has to approve.